**When reusing a tool name fails**

Redefining a tool under its existing name is the normal way to update it mid-conversation on the Claude Messages API, provided the type of tool stays the same. Swapping in a later version of a server tool passes that test. Giving a custom tool the name of a server tool does not, since the two are different types. In that case, a request using the `inline-tools-2026-09-15` beta and a by-value `tool_addition` block is rejected with status 400, and `error.details.error_code` reads `tool_name_conflict`.